A finance analyst named Tomás wants a spreadsheet with one line per model per day, biggest spend first. The Claude API's Get Cost By Dimension endpoint (beta) returns data in that shape. Its `data` array holds one row per combination of the `group_by[]` dimensions, and per time bucket when `time_bucket_width` is set, that has usage or cost in the range. With neither parameter, he gets a single row for the whole range.

```http
GET /v1/organizations/analytics/cost?starting_at=2026-09-01T00:00:00Z&ending_at=2026-09-08T00:00:00Z&group_by[]=model&time_bucket_width=1d&order_by=amount&order=desc
anthropic-beta: analytics-usage-cost-2026-08-24
```

Rows arrive in the order set by `order_by` and `order`. If Tomás also groups by `cost_type` or `token_type`, the rows split out by those components stay adjacent and are ranked as one unit rather than sorted separately. The call needs an Admin API key or a key with the `read:analytics` scope.